Each part of a local recording flow in the Zoom Meeting SDK on Windows has its own method. Support is checked with `IsSupportLocalRecording()`, and readiness with `CanStartRecording(bool, unsigned int)`. Permission is sought with `RequestLocalRecordingPrivilege()`. Recording begins with `StartRecording(time_t&)` and ends with `StopRecording()`. Callbacks are wired up with `SetEvent(IMeetingRecordingCtrlEvent*)`. The partner-built Zoom plugin's local recording guide lists all six under one interface, `IMeetingRecordingController`. In its example the controller pointer is `g_recordController`:

```cpp
// false = local recording, 0 = current user
SDKError err = g_recordController->CanStartRecording(false, 0);
```